`/effort high` and `/effort xhigh` are the Claude Code commands that raise effort, the setting for how long Claude thinks. At these levels Claude checks more edge cases and verifies more of its work before it answers, and that checking is where the additional time and tokens are spent. They fit tasks where correctness depends on cases that are quick to overlook: a bug in code you didn't write, a flaky test, or a schema change where Claude has to locate every reader of the old shape.